Marta runs operations for a recruiting agency and has been asked for a checklist: what does it take to get the firm's Claude Desktop users off the early Salesforce connection before it disappears? Their MCP server entry, which links Claude Desktop to Salesforce's hosted MCP server, has a URL ending in `headless-360`. That marks Salesforce's beta, which retires on March 8, 2027.

Her checklist has three steps:

1. A Salesforce admin repeats the whole org preparation, which means registering Claude Desktop as an agent, copying its Consumer Key and activating the **Salesforce** MCP server. The result is a new Consumer Key.
2. The Claude Desktop admin changes the plugin marketplace entry and the MCP server entry to the current values, including any copies in a group's permission policy.
3. Each user installs and connects the new Salesforce plugin, since the beta's plugin stops working after step 2.